**The Claude API token-counting endpoint and server tools**

The token-counting endpoint of the Claude API rejects server tools. A request that relies on one, such as tool search (which loads tool definitions only when needed), therefore cannot be sized through that endpoint. The workaround is to send the request to the model with `max_tokens: 1` and read the billed input from the result. This probe is a real model call: it is tiny, but it is paid, and it should be treated as spend.